Who makes the user profile, you or the Claude Console? On the Claude Platform path where one profile covers a whole application for Enterprise Frontier Safeguards (EFS), and nothing is approved yet, either can be the case. The Console handles it when it asked about your end users and you chose **No** with EFS selected, which creates a profile or selects one. The job is yours when no such question appeared: create a user profile of the `application` kind, then ask for EFS approval.